Eve Legal receives document templates from the plaintiff law firms on its platform, because the drafts that Eve produces must sound like the firm wrote them. Matt Noe, Eve's Co-founder and Chief Product Officer, said in Anthropic's case study: "We found Claude models, in particular Opus, really give us the style adherence of the law firm." He added, "It's very personalized to the lawyer's style of writing." Claude Opus 4.8 was Eve's production default for its most complex work at that time.